**Claude saved a chart with a Bash command in the code execution tool. Where in the API response do I find something I can download?**

Look in the `content` list of the `bash_code_execution_result`. The list has one entry for each file the command left in `$OUTPUT_DIR`, the output directory that each Bash call receives. Every entry carries a `file_id`, which you use to retrieve the file through the Files API. A chart written anywhere else stays in the container and gets no entry.

The same result has three more fields: `stdout` holds output from successful execution, `stderr` holds error messages if execution fails, and `return_code` is 0 for success and non-zero for failure. A command that succeeded but captured no files looks like this:

```json
{
  "type": "bash_code_execution_result",
  "stdout": "done",
  "stderr": "",
  "return_code": 0,
  "content": []
}
```